Every death of a trial participant is reported as a serious adverse event (SAE), with its date and cause documented from a death certificate or medical records where these can be obtained. A participant who withdraws consent may do so partially, giving up the intervention while keeping follow-up visits, or completely, which ends data collection. Whether data already collected may be used is something the protocol should clarify in line with the informed consent. These rules come from the subsection 7.2 guidance of the clinical-trial-protocol skill in Anthropic's GitHub repository anthropics/healthcare.